# Troubleshooting: Claude gives the likeliest answer, not one you can verify

Both problems below are exercises in AI Fluency for Scientists, a beta course on Claude Academy, and both trace back to the way an AI answers from statistical probabilities.

## Symptom 1: the "random" number keeps being 7

You send "Pick a random number between 1 and 10." to Claude on claude.ai, each time in a new chat, and 7 turns up often.

**Cause.** According to the course, the AI learned from text that people wrote, and 7 is the number people favor most. The reply is the most probable one, not a random draw.

**Fix.** Ask for a program in a new chat:

```
Make a small random number generator and use it to pick a random number between 1 and 10.
```

Claude then writes a brief program, runs it and tells you the result, which is actually random.

## Symptom 2: a recommendation arrives with no way to check it

After brainstorming five experiments with Claude, you ask, "Of the experiments we brainstormed, which is the best to start with?" and receive a single pick.

**Cause.** That pick is the same kind of answer as the 7. It is the likeliest choice, and the assumptions behind it are hidden from you.

**Fix.** Request an editable model in the same chat:

```
Build me a prioritization model for my five experiments that I can edit. List the assumptions you are making. Let me change any assumption to see how the ranking changes.
```

**Confirm.** Alter one assumption that does not hold for you, and see whether another experiment takes the top position.